A ticketing company answers fan questions with Claude Haiku 4.5, and traffic surges whenever a big concert goes on sale. The organization made a capacity commitment for that model to prepare for such days. The platform lead, scheduling a move to Claude Haiku 5.5, expects the arrangement to follow the traffic once the model ID changes.

That arrangement is a Priority Tier commitment, and Priority Tier is not supported on Claude Haiku 5.5. An organization holding such a commitment on Claude Haiku 4.5 has to plan capacity separately when it migrates.

For the lead, this is a task apart from the code edits. Changing `claude-haiku-4-5` to `claude-haiku-5-5` sends requests to a model where Priority Tier is unavailable, so capacity for on-sale days should be worked out before the switch. Anthropic's Model deprecations page shows how long Claude Haiku 4.5 stays available.